**Q: I disabled thinking in Claude Code's settings, but we go through a third-party provider and the model still seems to reason before answering. Bug?**

That is expected behavior. With this setting in place:

```json
{
  "alwaysThinkingEnabled": false
}
```

Claude Code normally turns extended thinking off for every session. On third-party providers, though, it leaves the `thinking` parameter out of the request instead of turning thinking off, and an adaptive-reasoning model may still think when that parameter is absent.

Setting the `MAX_THINKING_TOKENS` environment variable to `0` won't get around this, because it has the same model and provider limits as `false`. Also check which model you're running: Opus 5.5, Sonnet 5.5, Haiku 5.5 and the Fable models always think, so `false` has no effect on them.